**Q: I've only run my baseline so far, with no prompt changes to compare against. Is there any point building the claude-api skill's eval report yet, or does it need two versions?**

Build it now. A variant is one version of your app that was run through the eval, and the report does not need more than one. When a single baseline variant is all that exists on disk, `report.html` renders as a pure eval viewer: a per-case table plus transcripts that you can click through.

What you click depends on the builder. The full builder, `build-report.mjs`, gives click-through transcripts in the viewer. The lite builder, `build-report-lite.mjs`, gives links to the trace files instead. Either way, a baseline-only report is what `/claude-api build-eval` hands over after the baseline run.